**Where a `tnl_` value comes from**

A string beginning with `tnl_` and a hostname shaped like `abc123.tunnel.anthropic.com` are what an engineer needs to identify a Claude Enterprise MCP tunnel. They are its **Tunnel ID** and **Domain**, and an Owner copies them after making the tunnel. That happens in claude.ai at **Organization settings > Tunnels** (`https://claude.ai/admin-settings/tunnels`) through the **Create tunnel** button, which asks for a name that stays fixed permanently.